**So once the articles are loaded into the Zoom Virtual Agent knowledge base, the sync pipeline is finished? I was hoping to run it once and forget about it.**

No, the upsert of articles, tags and categories is step four of six. The "Virtual Agent Knowledge Base Sync Pipeline" use case in the partner-built Zoom plugin for Claude, from the GitHub repository anthropics/knowledge-work-plugins, adds two more steps. In step five you reconcile stale entries in the knowledge base and monitor sync errors. Step six is to re-run the sync on your release cadence. The flow is therefore a recurring one, in keeping with its purpose: content that lives outside Zoom must stay synchronized for Zoom Virtual Agent responses.